# Worked example: placing three Claude jobs that use adaptive thinking

A logistics company uses Microsoft Foundry and wants adaptive thinking, in which Claude sets its own depth of reasoning per request, for three Messages API jobs. Foundry can be hosted on Anthropic or hosted on Azure. Which option lists the model for each job?

**Step 1: write down the gap.** Ten models support adaptive thinking on the Anthropic-hosted option and aren't listed on the Azure-hosted one:

- Claude Opus 5.6, Claude Opus 4.7, Claude Opus 4.6
- Claude Sonnet 4.6
- Claude Fable 5.2, Claude Fable 5.1, Claude Fable 5
- Claude Mythos 5.2, Claude Mythos 5.1, Claude Mythos 5

**Step 2: route planning on Claude Opus 5.6.** The model is in the gap, so the job points to Microsoft Foundry (hosted on Anthropic). Staying Azure-hosted would mean choosing Claude Opus 5.5, Claude Opus 5, or Claude Opus 4.8, the only Opus models listed there.

**Step 3: shipment summaries on Claude Sonnet 5.6.** Either option works. Claude Sonnet 5.6, Claude Sonnet 5.5, and Claude Sonnet 5 are listed on both, and on Claude Models on Google Cloud (Google managed) as well.

**Step 4: an older invoice parser on Claude Sonnet 4.6.** This version is listed on Anthropic-hosted Foundry and on Google managed, and not on Azure-hosted Foundry.

**Result.** Microsoft Foundry (hosted on Anthropic) covers all three jobs with their current models. The Azure-hosted option covers only the summaries.

**Step 5: record the feature's data handling.** Adaptive thinking is "Eligible" for zero data retention, with restrictions that apply to Covered Models, and "Eligible" for HIPAA. The endpoint to which both statuses apply is `/v1/messages`.